**Remote sessions on a lab's compute servers after an update**

A research lab's systems administrator installs Claude's software on the compute servers herself, from an internal mirror. After an update in mid-December 2026, a student's laptop could no longer open a coding session on one of those servers.

Claude Desktop v19.28495.1 (2026-12-15) bundled Claude Code 2.1.347 and changed what SSH hosts, the remote machines that Code sessions connect to, needed: Claude Code 2.1.347 and the SSH helper version that begins with 1934eedc486e (in full, 1934eedc486ef01a6a0c1b5c217f4216a95a0b88). Administrators who install these on hosts themselves, or serve them from their own mirror, had to add both before computers updated. Until they did, updated computers might not start or reach SSH sessions there. Her fix was to add both versions. Version 19.28495.0, which some computers got first, used the same two versions.